**Is there a demo I can run before pointing the single agent loop kit at my own code?**

There is. Anthropic's single agent loop kit includes `examples/support-desk`, a small, runnable support agent made of a router and six subagents. It was built so that each subagent has a known right answer. The folder holds both versions of the system: `app/` is the before and `single_loop/` is the after. Follow `examples/support-desk/RUNBOOK.md` to watch Claude Code audit the system, fold one subagent (turn it into a skill and tools in the main agent) and print the before and after numbers.